**Is Cognition just a customer buying model access from Anthropic, or do the two teams actually work together?**

Walden Yan, co-founder and CPO of Cognition, described it as a two-way relationship, saying "The feedback loop goes both ways." In Cognition's Q&A with Anthropic, he said Anthropic has sent engineers to work with Cognition on trying new capabilities with models. In the other direction, Cognition, the company behind the AI software engineer Devin, gave Anthropic feedback and sent many examples. According to Yan, that feedback did improve the future models, which he said was really nice to see.